`trustBootstrapDelivery` is a boolean key in Claude Desktop, available since version 1.26832.0 and settable only in an MDM profile or the local configuration file. It skips the consent prompt for what the organization's bootstrap server (the HTTPS endpoint returning each user's configuration) delivers. That prompt covers settings such as sign-in addresses, inference endpoints, helper scripts, and connectors. With the key unset, the prompt is skipped only if machine-wide device management set `bootstrapUrl`, the server's address. On such a device, users are asked only if the key is `false`.